**Self-test: Claude's text editor tool**

The text editor tool is an Anthropic-schema tool that Claude uses through the Messages API to view and modify text files. Try each question before reading its answer.

**1. Which commands did the tool have when it first shipped?**
Five: `view`, `create`, `str_replace`, `insert` and `undo_edit`. They came with `text_editor_20241022`, the initial release of October 22, 2024, which launched with Claude Sonnet 3.5. That model has since been retired.

**2. True or false: `text_editor_20250124` added new capabilities.**
False. Its capabilities were identical to those of `text_editor_20241022`. What set it apart was that it had been optimized for Claude Sonnet 3.7.

**3. The identifier ends in 20250124. What date does its change log entry carry?**
March 13, 2025. That entry marked the introduction of standalone documentation for the text editor tool, so the entry's date differs from the digits in the identifier.

**4. Which version dropped a command, and which command was it?**
`text_editor_20250429`, released on April 29, 2025 as the text editor tool for Claude 4, removed `undo_edit`. Every other capability was kept.

**5. What else changed in that April 2025 release?**
The tool's name was updated to reflect an architecture based on `str_replace`, the command that swaps an exactly matched piece of text for new text. A request that uses `text_editor_20250728` names the tool `str_replace_based_edit_tool`.

**6. What is the tool's HIPAA status, and for which endpoint?**
It is eligible for HIPAA readiness. The applicable endpoint is `/v1/messages` with the `text_editor` tool.